A developer exports fresh AWS keys, creates an SDK client for Claude in Amazon Bedrock (`bedrock-mantle`) with no explicit credentials, and finds that the keys aren't being used. A bearer token (an Amazon Bedrock API key) left in the environment explains this. The AWS credential chain, which covers `AWS_ACCESS_KEY_ID`, `AWS_SECRET_ACCESS_KEY` and `AWS_SESSION_TOKEN`, ranks last. Credentials handed to the client at creation rank first, and between the two sits the variable to check, `AWS_BEARER_TOKEN_BEDROCK`.